**Nullable fields in Inference hooks content blocks**

Most content block fields in an Inference hooks transcript can be `null` when the value isn't known. The exceptions are `type`, a `text` block's `text`, and a `tool_result` block's `content` and `is_error`. The `tool_info` field of a `tool_use` block follows another rule: it is omitted and never set to `null`. As an example, an image arrives as an `attachment` block with both `file_name` and `text` set to `null`. These rules matter to the AI security server that parses Inference hooks requests, which exist only for Claude Enterprise organizations.